To run one Claude Code session without dynamic workflows, and without editing any settings file, use the environment variable `CLAUDE_CODE_DISABLE_WORKFLOWS`. Settings can't undo it for that session: neither a `true` value for `enableWorkflows` nor a `false` value for `disableWorkflows` restores workflows. The reverse holds as well, so the variable offers no way to re-enable workflows that `disableWorkflows` has turned off.